**Q: I avoid running long builds as background commands in Claude Code because of the time limit. I mostly work in VS Code. Any way around it?**

You don't need a workaround in VS Code on a current version. Claude Code 2.1.288, released October 2, 2026, changed the background command time limit to apply only in unattended sessions. Terminal, desktop app and VS Code sessions have no limit.

The limit still holds in unattended sessions, which are those run with `-p`, through the Agent SDK, in CI, or in the cloud. A long background build has no time limit in your VS Code session, but the same build started from a CI run or a cloud session remains subject to it.